**I set `availableModels` in the admin console. Claude Tag runs in the cloud, so I assume it inherits that list like our other Claude Code cloud sessions?**

It doesn't. Although Claude Tag sessions run in cloud environments, Claude Code's server-managed settings are not delivered to them, so a model allowlist configured in the admin console has no path to those sessions. When Claude Tag sessions run in a self-hosted environment, meaning your organization's own compute, they still read the managed settings file in the runner image. For setting the model that Claude Tag sessions use, the Claude Tag admin guide covers it under "Choose the model for a scope".